**How do I see why a session's earlier spawn requests were sent?**

*I grepped my Claude Code orchestrator log for the `session_...` ID and got nowhere.*

That is the wrong identifier. In a Claude Code self-hosted environment (public beta on Team and Enterprise plans), search for `session=` and the session's `CLAUDE_RUNNER_SESSION_UUID`, and do it in the log of every orchestrator replica. Two kinds of line show the reason:

- `[runner:orchestrator] ok session=` means your `spawn-runner` hook, which starts runners on demand, exited 0.
- `[runner:orchestrator] nack session=` means the orchestrator is reporting a failed spawn request to Anthropic.

On both, the text after `reason=` is the value of `CLAUDE_RUNNER_SPAWN_REASON` for that request, and `reason=-` shows that it was unset. The variable requires Claude Code v2.1.318 or later on the orchestrator.